**Q: Sign in with Claude integration is coded. How do I confirm it works before publishing?**

Run the sign-in flow yourself, using the Claude account of one of the app's test users. A new OAuth app for Sign in with Claude, which is a beta service, admits only those people, and whoever created the app in the Claude Console already counts as one.

Check two results. First, the approval page that Claude shows during sign-in should carry your app's name. Second, inspect the token response that your code receives and confirm that it includes an `id_token`.